Stopping work that was submitted by mistake, such as the same Claude Message Batch sent twice, takes one call and one error check in Go. A Message Batch is a set of Messages API requests that run asynchronously. The method for the job is `Cancel` on `client.Messages.Batches`, and the batch it returns reports `"canceling"` as its `ProcessingStatus`.

```go
canceled, err := client.Messages.Batches.Cancel(ctx, batch.ID, anthropic.MessageBatchCancelParams{})
if err != nil {
    log.Fatal(err)
}
fmt.Println("duplicate batch is", canceled.ProcessingStatus) // duplicate batch is canceling
```